**Q: People keep complaining that they have to log in to everything again inside Claude Desktop's browser. Can they bring over their logins from Chrome? We have some Windows machines.**

In Claude Desktop on 3P (third-party deployments), the boolean `builtinBrowserDataImportEnabled` (since 20.12914.0, not available in the Admin Console) lets users import another browser's cookies so sites open signed in. Each user confirms the import on their computer, then picks the browser and the sites. Claude can use those sites signed in as that user, under the same site policy and safety check.

An import from a Chrome-based browser also copies the chosen sites' saved data. Your Windows users can import only Firefox cookies.

Switching the key off later does not remove anything: imported cookies remain until they expire or the user clears the browser's data.